**The `scope` field in a Zoom Server-to-Server OAuth token response**

The `scope` field of a Zoom Server-to-Server (S2S) OAuth token response lists the token's scopes, which are the permission strings that limit its API access. According to the OAuth scopes-architecture guide in the partner-built Zoom plugin (in Anthropic's knowledge-work-plugins GitHub repository), the value is a single string with the scopes separated by spaces. The guide reads it alongside the access token:

```javascript
const { access_token, scope } = tokenResponse.data;
console.log('Scopes:', scope); // "meeting:read user:read recording:write"
```